**Compliance settings that block the self-hosted Agent Proxy**

An organization with HIPAA enabled, with customer-managed encryption keys (CMEK), or with FERPA settings is an example of one whose compliance settings can rule out the self-hosted Agent Proxy for Claude Code. Your Anthropic account team is the contact in that situation. The refusal shows up as an error that includes `is not available for organizations with restricted compliance settings`.